`MANAGED_AGENTS_MCP_TOKEN` holds the bearer token for the Streamable HTTP version of the Managed Agents MCP server quickstart (`managed-agents/mcp-server-typescript` in Anthropic's claude-quickstarts), the version used from claude.ai. The server refuses to start without a token of at least 32 characters. The quickstart generates one with OpenSSL and appends it to `.env`, and the user should keep it:

```bash
echo "MANAGED_AGENTS_MCP_TOKEN=$(openssl rand -hex 32)" >> .env
```